**We auto-approve anything named `crm_search`. Reviewer objected. Why?**

Your reviewer has a point: names aren't unique. With Inference hooks (Claude Enterprise only), a different tool can reach your AI security server carrying the same `tool_name`, and the same `tool_info.type` too, so neither value is enough to justify an allow verdict.

What confirms a server's address is an `origin` paired with `verified_origin` set to `true`, which happens only when Anthropic connects to that server itself. A Python check for an allowlisted server looks like this:

```python
info = block["tool_info"]
confirmed = (
    info.get("origin") == "https://mcp.crm.example.com"
    and info.get("verified_origin") is True
)
```

When `verified_origin` is `false` or `origin` is absent, the address is unconfirmed, so that call shouldn't pass on its name alone.